A Java developer watches a coding agent burn time hunting for external material and asks whether a newer model would waste less effort. JetBrains measured something close to this, as its CTO Vladislav Tankov told Anthropic in August 2026. In JetBrains's evaluations, Claude Fable 5 needed about 22% fewer steps than Opus 4.8 to reach a solution, getting to working code with less trial and error. The Java tasks showed where the effort went. Opus 4.8 repeatedly tried to pull in outside resources that almost never help in JetBrains's environment, whereas Claude Fable 5 skipped that entirely and worked with the code in front of it. Tankov added that Claude Fable 5 shows better engineering habits more generally.